**A 400 status from `POST /v1/environments`**

When creating an environment through the Claude API's beta Create Environment endpoint yields HTTP status 400, the response body may carry a code specific to this endpoint. Two codes are paired with that status, so a client has to read the `error.details.error_code` field to know which one occurred. The value there can be `organization_on_hold` or `claude_code_key_creator_not_member`.